**Checking spec documents without leaving the coding session**

Devraj maintains a repository in which requirements live as Word documents and test data as Excel workbooks. While working in a Claude Desktop Code session, he kept opening other applications just to glance at them, then losing his place among the source files.

The Files pane in Code handles this. Claude Desktop v1.44121.1 (2026-09-02) changed it to open files as tabs beside a collapsible file tree. A single click opens a preview tab, which suits a quick look. PDF, Word, Excel, and PowerPoint files got inline previews, so Devraj can read the spec and the workbook inside the pane. The release also brought multi-select and richer right-click menus to the pane. When he needs more room for a tab, he collapses the tree.